Safety and Identity Verification is one of the areas in which the education company ClassDojo uses Claude. According to Anthropic's case study, Claude powers conversational verification flows whose job is to ensure that only authorized users can access school spaces. The study says these flows improve security while creating a more natural user experience.